# Specification: failure labels for a multi-language Claude streaming gateway

**Scope.** Workers in Go, Rust, Java, PHP and Ruby stream Claude API replies through Anthropic's SDKs. Each failure gets one label: `response`, `stream_event` or `transport`.

**R1. Capture stream events with the SDK's own mechanism.** A stream event here means an error that the API sends inside an open stream.

| Worker | Mechanism |
| --- | --- |
| Go | `errors.As(stream.Err(), &apierr)` |
| Rust | `StreamError::Event(error)` |
| Java | `SseException` |
| PHP | `APIStatusException` |
| Ruby | `APIStatusError` |

PHP and Ruby use those same classes for error responses, so the class alone cannot decide the label.

**R2. Never label a stream event by status.** Its HTTP status is the stream's 200 or is absent, so 429 and 529 handlers miss it, as do the classes for individual error codes. Workers record `error.type` instead, read through `Type()` in Go, `error_type()` in Rust, `type()` in Java, `getType()` in PHP and `type` in Ruby. A future Python or TypeScript worker reads `type`, and a C# worker reads `Type`.

**R3. Go workers test one type.** No per-status classes exist. With `apierr` declared as `*anthropic.Error`, a successful `errors.As(err, &apierr)` on the call's error means `response`, and a check such as `apierr.StatusCode == http.StatusTooManyRequests` narrows it. Every other non-`nil` `err` is `transport`: a failed connection, a client timeout or a mid-stream drop.

**R4. Rust workers match two types.** Both come from the `anthropic` crate's root. `CallError::Api` maps to `response` and `StreamError::Event` maps to `stream_event`. The `Timeout` and `Connection` arms, which exist on `CallError` and on `StreamError`, map to `transport`. Since the first matching arm wins, guarded arms precede unguarded ones.